When Hebrew, Arabic, Persian, Urdu or another language written right to left (RTL) shows up jumbled in Cowork or Claude Desktop chat, a plugin in the Claude marketplace addresses that problem. The fix comes from teaching Claude how to structure responses that combine text of different writing directions. That plugin is called Rtl Chat Fixer.